**Our retry logic checks the Activity Feed after a `503` on a Claude Tag Bundle change to see whether the write landed. Good idea?**

It's unreliable, because after a `503` the feed and the stored Bundle can disagree. How they disagree depends on what you changed:

* A repository request can leave an event with an empty list of repository changes.
* A plugin request might leave no event at all.
* A credential or domain entry request can leave events even though nothing was saved.

Have your retry logic read the Bundle itself: its repository lists, plugin list, credential list, or domain entries, whichever the failed request touched. The Claude Tag API is in beta and open only to Claude Enterprise organizations.